To have every newly arrived email checked for a meeting request, the Claude Agent SDK email agent demo (in anthropics/claude-agent-sdk-demos) specifies an event-driven TypeScript script, called a listener, that is tied to incoming mail. Three `config` values set this up: `event: "email_received"` picks the trigger, `enabled: true` makes the script active, and `id: "meeting_extractor"` identifies it uniquely. The example with these settings is the Meeting Request Extractor, whose file path is `agent/custom_scripts/listeners/meeting-extractor.ts`.